"Platform" has a specific meaning in Enterprise Frontier Safeguards (EFS) on Claude models on Google Cloud (Google managed): it is a company that serves Claude to its own customers, called end customers, out of a Google Cloud project. With EFS on, retained prompts and responses are written to a Cloud Storage bucket in the platform's own project. EFS is in beta, a stage that Google Cloud labels Preview, and batch prediction is not covered.